**Q: Which key controls server-side Auto mode checks in Claude Desktop? We deploy through MDM on most machines and use a local file on a few.**

The managed configuration key arrived in Claude Desktop v4.16336.0 (2026-11-03), and it has a different name in each format. For MDM deployment by plist or registry, it is `inferenceGatewayAutoModeServerChecks`, a boolean described as "Server-side Auto mode checks". For a local configuration file or bootstrap remote configuration, the same setting is written in JSON as `autoModeServerChecks` inside the `inference` object:

```json
{
  "inference": {
    "autoModeServerChecks": true
  }
}
```

Your MDM profile takes the long flat name, and your local files take the shorter nested one. The value is `true` or `false` in either place.